**KEDA scaled in our Claude Code self-hosted runners exactly when all our orchestrators lost their connection. I assumed missing data meant "change nothing"?**

That holds for HPA, which keeps the current replica count on a missing metric. KEDA's Prometheus scaler, at its default `ignoreNullValues: "true"`, reads an empty result as zero and scales in.

The empty result comes from the gate. A scaling query filtered on `claude_code_self_hosted_orchestrator_connected == 1` returns no data during a full poll outage, when every replica of the orchestrator (the optional process that starts runners as sessions queue) is disconnected. Change this setting on the ScaledObject:

```yaml
ignoreNullValues: "false"
```

You can optionally add a `fallback` replica floor. Claude Code self-hosted environments are in public beta on Team and Enterprise plans.